**When to skip the embedded pattern**

The embedded pattern in Claude Code places a verification check inside one producing skill, so the check belongs to that single workflow and fires with it. Delba de Oliveira's July 22, 2026 article on verification loops advises skipping it for checks that span workflows. Such checks should be standalone skills, which you invoke deliberately after the artifact exists, so that they can be called from any context.